"Bump Claude SDK, one hour" reads the sprint ticket for a podcast-transcript app written in TypeScript. The target is TypeScript SDK 1.0.0, and the developer who picks up the ticket wants to know whether the estimate is realistic.

The client SDK and `ant` CLI versions released on October 21, 2026, TypeScript SDK 1.0.0 among them, changed three separate things:

1. **Default API version.** They send `2026-10-21` by default. The guide "Migrating to API version 2026-10-21" shows how to upgrade.
2. **Other breaking changes.** Some breaks don't depend on the API version, so handling the new version alone may leave code to fix. These are covered under "SDK and CLI changes".
3. **License.** They are licensed under Apache 2.0 instead of the MIT License.

The ticket is better split into three tasks, including an update to any place where the app lists the SDK as MIT-licensed.